**Restart Claude Desktop to load a new device content list**

After an admin deploys a new list of content categories to a device, for example adding `toolDetails`, Cowork's OpenTelemetry events don't reflect it until Claude Desktop restarts. Even after the restart, any Cowork session already running in the cloud is unaffected by the new value. This timing belongs to the `otlpContentCapture` key, the per-device setting for content in Cowork monitoring events, which Claude Desktop versions before 1.15962.0 ignore.